# Troubleshooting server-side fallback on Claude message threads

These entries cover the Claude API when a message thread (beta, a conversation stored server-side and extended by continue requests) is combined with the `fallbacks` parameter.

**A continue request returns 400 `thread_fingerprint_mismatch`.** Check whether this request includes `fallbacks` while the create request did not, or the reverse. Presence must be consistent for the whole thread. A different value is allowed.

**The requested model refused, and a listed fallback never answered.** The API silently skips a fallback model when it cannot rebuild the thread's conversation for that model. Claude Opus 5.5 might be skipped on a Claude Opus 5.6 thread, and Claude Sonnet 5.5 on a Claude Sonnet 5.6 thread. With no fallback remaining, the refusal is what you receive. To reach the skipped model, send the full conversation without `thread`.

**Every create request goes to the fallback model.** Sticky routing is a likely cause. It begins when a create request, or a request with no `thread`, falls back. For roughly an hour afterward, create requests for the same conversation that carry `fallbacks` might bypass your requested model. The API stores none of these turns, and each answer starts the hour again. To get a stored thread at once, create one with `model` set to the `model` named in the `fallback_message` entry of `usage.iterations`, without `fallbacks`, using parameters that model accepts.

**You suspect sticky routing on a continue request.** Rule it out: continue requests neither trigger sticky routing nor follow it. It is also absent for an organization or workspace that uses zero data retention or customer-managed encryption keys.